After an acquisition, a greeting-card company's developer must label three Claude accounts in an inventory: one where designers chat, one where engineers run API jobs, and the acquired studio's API account, which hangs off nothing.

The Compliance API's organization model supplies the labels. A Claude Enterprise tenant has one parent organization, the top-level container that centralizes identity. Linked to it are organizations of two kinds: claude.ai organizations, where users chat and store content, and Claude Console organizations, where users manage Claude API workloads. If both are linked to the parent, the designers' account is the first kind and the engineers' is the second.

The studio's account is a standalone Claude Console organization, meaning it has no parent organization. It is not part of any Claude Enterprise tenant, and it uses Admin API keys with the Compliance API.